**Is it safe to assume every evaluation end event has a start before it?**

My integration test for Claude Managed Agents asserts exactly that, and it fails in the case where I cancel right away.

**Answer:** The assumption breaks for interrupts. Managed Agents (beta) emits `span.outcome_evaluation_end` with `result` set to `interrupted` whenever a session is interrupted while an outcome (a rubric-graded goal) is active. That holds even if the grader had not begun evaluating anything yet, so the end event can arrive alone.

You can detect the case from the event itself. When no `outcome_evaluation_start` fired before the interrupt, `outcome_evaluation_start_id` is an empty string. Adjust the test so that an `interrupted` result with an empty start ID counts as valid, and skip any lookup of the start event.